Background auto-update in Claude Code doesn't run the command that a plugin entry uses to generate its archive download headers, and neither does session start for a plugin whose archive has never been downloaded. The user still needs to learn that this plugin with a `headersHelper` is waiting for a manual install or update, so Claude Code reports it in `/plugin`, under the Errors tab.